Three out of four roles falls short. Take an administrator who lacks Project Owner on a Google Cloud project but holds `roles/storage.admin`, `roles/cloudkms.admin`, and `roles/iam.roleAdmin` there. To set up customer-owned storage on Google Cloud Storage for Enterprise Frontier Safeguards, Anthropic's beta feature, this administrator is still missing one project role. The requirement is Project Owner or all four roles, and the fourth is `roles/serviceusage.serviceUsageAdmin`.